The `claude plugin eval` command exists, according to its claude.com changelog entry, so that a plugin developer can tell whether a change made a plugin better or worse before shipping it. It supports that judgment by running the plugin's eval suite (its evaluation cases) against Claude Code and returning scores that can be reproduced.

```
claude plugin eval
```